**I like Claude's memory, but I want a fresh take on one task. Can I switch it off halfway through a chat?**

You can turn it off for one chat, but only at the start. Open a new chat, click the "+" menu, and turn off "Memory" before you send the first message. The same steps apply to a Claude Cowork task. Claude won't use or add to your memory in that chat or task, and your other chats and tasks aren't affected.

The setting is fixed when the task starts and can't be changed later, so for a conversation that's already underway, you need to start a new one. Turning off memory for a single chat is available on the web, Claude Desktop, and the latest version of Claude Mobile.